**Writing and storing an MCP group charter**

A Model Context Protocol (MCP) group drafting its charter can copy the template at `docs/community/charter-template.mdx`, save the result in MDX format as `docs/community/<group-name>/charter.mdx` in the modelcontextprotocol repository, and add it to `docs/docs.json`. Keeping such a document is mandatory for both group types, Working Groups and Interest Groups, and it has to follow the template's structure. The obligation and the paths are specified in SEP-2149, the group governance and charter Specification Enhancement Proposal created 2025-01-15 and now Final.